**Making 150-character chunks that share 20 characters**

To cut text into 150-character pieces where each piece repeats the last 20 characters of the previous one, begin every new piece 20 characters before the previous one ended. With those default values, the second piece starts at index 130. This is size-based chunking with overlap, used to prepare documents for RAG (Retrieval Augmented Generation) with the Claude API. The Python function `chunk_by_char` implements it through `chunk_size` and `chunk_overlap`:

```python
def chunk_by_char(text, chunk_size=150, chunk_overlap=20):
    chunks = []
    start_idx = 0
    while start_idx < len(text):
        end_idx = min(start_idx + chunk_size, len(text))
        chunk_text = text[start_idx:end_idx]
        chunks.append(chunk_text)
        start_idx = (
            end_idx - chunk_overlap if end_idx < len(text) else len(text)
        )
    return chunks
```